Uncommitted tracked changes are lost after a session in a Claude Code self-hosted environment (public beta for Team and Enterprise plans), whichever way the runner is configured. With `--capacity 1`, the start of the next session hard-resets or re-clones the canonical clone that the runner reuses. With a `--capacity` greater than one, each session's worktrees are deleted as soon as the end-of-session script returns. That script is the single opportunity to rescue the work, and it is the `post-session` lifecycle hook.